**Q: My understanding is that `/matter-intake` lets me review what it's about to save before anything is written. Is that correct?**

That's correct. The `/matter-intake` skill in the litigation-legal plugin of Anthropic's claude-for-legal repository tells Claude to confirm before writing. Claude is to show the user two things: the structured row bound for `_log.yaml`, which is the portfolio's matter log, and the content of `matter.md`, which is the full narrative intake for that matter. The prompt that accompanies them is:

> Here's what I'll write. Flag anything wrong or thin before I commit.

A lawyer who spots a wrong jurisdiction or a sparse risk triage can point it out at this step, before either file is committed.